With nothing but Slack's IDs in hand, you can write a Claude Tag channel resource in Terraform right away, but a workspace resource needs a different ID. Slack's workspace and channel IDs go into the `slack` argument of `anthropic_beta_claude_tag_slack_channel`. The `id` argument of `anthropic_beta_claude_tag_slack_workspace` takes an `slws_` Claude Tag ID instead. A single-channel or single-workspace data source can look up the `slch_` or `slws_` ID from Slack's IDs through `find_one_by`. Claude Tag's API is a beta limited to Claude Enterprise organizations.